The `effort` setting has different shapes in the request and the response examples for Create Agent (`POST /v1/agents`, Claude API Managed Agents beta). The request sends it as a plain string, `"effort": "high"`. The sample response returns an object with a `type` field, placed inside a `model` object that also has `id`, `inference_geo` and `speed`.

```json
"model": {
  "id": "claude-opus-5-5",
  "effort": {
    "type": "low"
  },
  "inference_geo": "inference_geo",
  "speed": "standard"
}
```